**Installing plugins before Claude runs in a GitHub workflow**

To make a plugin available before Claude starts working, a workflow states where the marketplace lives and which plugin to install. In the Claude Code GitHub Action, the marketplace Git URLs go in `plugin_marketplaces` and the plugin names go in `plugins`, with one entry per line in each. Neither input is required.

```yaml
plugin_marketplaces: "https://github.com/anthropics/claude-plugins-official.git"
plugins: "code-review@claude-plugins-official"
```

The part after `@` is the marketplace name, which comes from the marketplace's own manifest and not from its repository URL.